**Q: We use Claude Code through the Claude Console. I'd love a nightly job that collects each developer's numbers, plus somewhere to eyeball them. What fits?**

Two tools cover this for API organizations. For the quick look, the Console dashboard displays spend and lines accepted for every member. For the scheduled job, use the Claude Code Analytics API, which hands back per-user metrics at daily granularity. Calls to it use an Admin API key, so get one before you write the job.

Be careful with the name: the Enterprise Analytics API is a different API meant for the Claude Enterprise plan. Also, usage through Amazon Bedrock, Google Cloud's Agent Platform or Microsoft Foundry isn't covered by the Claude Code Analytics API.